**List chats** is an endpoint of Anthropic's Compliance API that lists chat metadata. It offers filtering capabilities for targeted compliance review, and it is called with a GET request:

```http
GET /v1/compliance/apps/chats
```

The results come back in chronological order, sorted time ascending by the `order_by` key. When two chats tie on that key, the endpoint breaks the tie by id.